The request sequence for MCP tunnels on Claude Platform (research preview) has three numbered steps.

1. cloudflared, the connector in your network, opens an outbound connection on port 7844 to the tunnel edge (Cloudflare's edge servers), and that connection stays open.
2. The Anthropic back end sends the MCP request to the edge over outer mTLS. The open connection carries it to cloudflared, which hands it to the proxy, Anthropic's routing component, at `localhost:8080`.
3. The proxy routes the request by hostname to the upstream MCP server in your network.

The response goes back along the same path, reversed.